Asking in ordinary language for an inventory system's automation tests to be run, or for a Sequencer montage for an intro cutscene, is how users direct Claude on an Unreal project after connecting to the editor's Model Context Protocol server. Other listed example requests put a Niagara emitter on a campfire actor, spawn a BP_Enemy at the player start location, or create a material instance from M_Base with roughness 0.3. These examples come from the claude.com marketplace listing for Unreal Engine Skills, a Claude Code plugin.